A written copyright infringement claim sent to Anthropic about a Claude user must contain six items:

1. A physical or electronic signature of the person authorized to act for the copyright owner.
2. A description of the copyrighted work.
3. A description of where the allegedly infringing material is located on the platform.
4. The claimant's contact information.
5. A statement of good-faith belief that the use is not authorized by the owner, its agent, or the law.
6. A statement, under penalty of perjury, that the information is accurate and that the claimant is the owner or authorized to act for the owner.